**Do data and lint packages need installing before a cloud session?**

Someone who wants Claude to work with pandas, SciPy, matplotlib, or scikit-learn in a Claude Code cloud session doesn't have to install those packages first. Nor is a setup script needed for black, mypy, pytest, or ruff, or for pip, poetry, and uv. All of them belong to the Python 3.x toolchain that cloud sessions ship with, so a session in the Default environment, which defines no setup script, already has them.